**Q: We built a status report that runs in a `limited` sandbox and lists sessions, vaults and memories in a second organization's account. Anything to worry about?**

Yes, all three reads are restricted. When another organization owns the key, a `limited` cloud sandbox in Claude Managed Agents (beta) gets 403 on:

- Requests for agents, sessions, environments or deployments that aren't already covered by the create, update, run and event restrictions, including plain reads.
- Requests that read or archive vaults or vault credentials.
- Requests that read memory stores, memories or memory versions.

"Another organization" here means one other than the session's organization. The 403 errors roll out in stages from December 14, 2026, so the report may run normally until the change reaches your sandboxes. Relocate it without waiting for the first failure.